A failed Zoom meeting and a meeting that ends normally trigger the same callback in the Windows C++ template from the partner-built Zoom plugin (Anthropic's knowledge-work-plugins repository): both `MEETING_STATUS_FAILED` and `MEETING_STATUS_ENDED` call `onMeetingEnded`, though only the failure prints the `iResult` code. Earlier in the lifecycle, the connecting state (`MEETING_STATUS_CONNECTING`) calls `onMeetingJoined`, and the in-meeting state (`MEETING_STATUS_INMEETING`) calls `onInMeetingCallback`. This mapping is in `MeetingServiceEventListener::onMeetingStatusChanged`.

```cpp
    case MEETING_STATUS_FAILED:
        std::cerr << "Meeting status: FAILED (code: " << iResult << ")" << std::endl;
        if (onMeetingEnded) onMeetingEnded();
        break;
    case MEETING_STATUS_ENDED:
        std::cout << "Meeting status: ENDED" << std::endl;
        if (onMeetingEnded) onMeetingEnded();
        break;
```